# Worked batch: four browser calls, four decisions

Claude can issue several calls to the browser use tool (`browser_toolset_20260801`, Claude API) in one turn. The executor must then decide which result gets a `browser_state` block, the structure that lists all open tabs and any `state_changes`. Suppose `tab-1` is the only open tab and the turn contains these calls.

**Call 1: `left_click` on `ref_5`.** The link opens a second tab that Claude did not request. The change happened here, so this result reports it, marking the tab the executor left active:

```json
[
  { "type": "text", "text": "Clicked element ref_5." },
  {
    "type": "browser_state",
    "tabs": [
      { "tab_id": "tab-1", "title": "Documentation", "url": "https://example.com/docs", "active": true },
      { "tab_id": "tab-2", "title": "Pricing", "url": "https://example.com/pricing" }
    ],
    "state_changes": [{ "type": "tab_opened", "tab_id": "tab-2" }]
  }
]
```

**Call 2: `list_tabs`.** Nothing has changed since call 1, yet each successful tab-management result (`new_tab`, `switch_tab`, `close_tab`, `list_tabs`) needs a block of its own. Send the same two tabs and omit `state_changes`.

**Call 3: `read_page`.** For members outside tab management the block is optional, and no tab, title or URL changed. Omitting it is fine. Including the complete `tabs` inventory is also free, as the API deduplicates identical state.

**Call 4: a second `left_click` that fails.** Before the failure, the page opened `tab-3` and began a download. This result has `is_error: true`, so it carries error text and neither a block nor `state_changes`.

The two leftovers from call 4 are treated differently. The `download_started` entry is postponed and sent on the next successful result. The new tab never gets a `tab_opened` entry; `tab-3` just appears in that next result's `tabs` list.